A dental-lab supplier runs an agent on Amazon Bedrock that keys crown orders into a desktop program, and the team wants a newer model this quarter without touching the desktop-control code. That code uses `computer_20251124`, the earlier version of computer use, Claude's client-side tool for screenshots, mouse and keyboard.

The choice of model decides whether the plan holds. Amazon Bedrock still accepts `computer_20251124` for Claude Opus 5.5, Claude Sonnet 5.5, Claude Fable 5.2 and Claude Mythos 5.2. Claude Opus 5.6 and Claude Sonnet 5.6 get no such exception: the earlier computer use tools return a 400 for them, on Bedrock as well.

To reach either 5.6 model, the team switches to the computer toolset and updates the agent loop to match its call format:

```python
tools=[{"type": "computer_toolset_20260801"}]
```